**My booking function crashes when the passenger count comes in as the string `"2"`. Using the Python SDK. What's the fix?**

Turn on strict tool use: set `"strict": True` at the top level of the Claude API tool definition so the parameters exactly match your schema.

```python
client = anthropic.Anthropic()
response = client.messages.create(
    model="claude-opus-5-6",
    max_tokens=1024,
    messages=[{"role": "user", "content": "Search for flights to Tokyo departing June 1, 2026"}],
    tools=[
        {
            "name": "search_flights",
            "strict": True,
            "input_schema": {
                "type": "object",
                "properties": {
                    "destination": {"type": "string"},
                    "departure_date": {"type": "string", "format": "date"},
                    "passengers": {"type": "integer", "enum": [1, 2, 3, 4, 5, 6, 7, 8, 9, 10]},
                },
                "required": ["destination", "departure_date"],
                "additionalProperties": False,
            },
        }
    ],
)
```

When the stop reason is `tool_use`, the `input` follows `input_schema`: `passengers`, if present, is an integer from 1 to 10, and both required fields are there. Since `passengers` isn't listed in `required`, your function should cope with a call that omits it.